**Q: Does `update_cli_version.py` in claude-agent-sdk-python accept `latest`? Or a tag like `v2.1.207`?**

Neither. Running `update_cli_version.py <version>` writes the file only when you pass a concrete version. According to the repository's `verify` skill, these inputs are all rejected: `latest` and `stable`, `v2.1.207`, `next`, `2.1`, and a quote-breakout string. Each kind of bad input makes the script exit 1 with a distinct message, and the file is left untouched. The skill points out that the entire surface of the version validator is reachable through this one command, so when you test a change, confirm the exit code, the message and the unchanged file for every rejected value.